**Noticing that a plugin has been removed**

No event is produced when a Git synchronization or an account deletion removes a plugin from a Claude Enterprise organization. A security inventory built on the Plugins API learns of it from the plugin's absence in the complete list. That is one reason for the nightly job to fetch all plugins each time, reading each one's `reach` classification and `content_scan` result along the way. The job keeps requesting pages until `next_page` comes back `null`, starting from `GET /v1/organizations/plugins?limit=100`.